A language tutoring app fetches one exercise, waits for the learner's answer, and has Claude think about the mistake before choosing the next exercise. The developer wonders whether bundling these steps into a script would speed up lessons.

Programmatic tool calling on the Claude API, where Claude calls tools from code in a code execution container (`code_execution_20260120` or later), fits this app poorly for three reasons. When each call depends on Claude reasoning over the previous result, the script cannot skip the model round trip. Tools that need immediate user feedback between calls are also a weak match. Finally, a few calls with small responses may save less than the container and script overhead costs, especially on a conversation's first turn.

Direct calling suits the tutor's tools: omit `allowed_callers`, the field naming who may invoke a tool, or set it to `["direct"]`.